**Q: I already have tool calling working in Python. What do I add so that Claude Sonnet 5.5 thinks while using my tools? Do I need a beta header?**

No beta header is needed. Thinking on Claude Sonnet 5.5 is adaptive, and `output_config` sets how hard the model thinks. With the Anthropic Python SDK, where `tools` is your list of tool definitions and `messages` is the conversation:

```python
response = client.messages.create(
    model="claude-sonnet-5-5",
    max_tokens=16000,
    thinking={"type": "adaptive", "display": "summarized"},
    output_config={"effort": "xhigh"},
    tools=tools,
    messages=messages,
)
```

These are the settings in the Claude Cookbook's multiple-tool example. Thinking tokens count toward `max_tokens`, so leave headroom. On this model `display` defaults to `"omitted"`, which returns thinking blocks with empty text, while `"summarized"` returns a readable summary. At lower effort the model may skip thinking on easy requests, which is why the example uses `"xhigh"`.